# Troubleshooting: the Claude Java SDK rejects a structured outputs schema

**Symptom.** A call to `outputConfig(Class<T>)` fails schema validation before any request has gone to the Claude API.

**Background.** Structured outputs constrain Claude's response to a JSON schema and accept only part of the JSON Schema language. The Java SDK generates schemas from your classes to fit that subset. Two checks apply: local validation, which `outputConfig(Class<T>)` runs on the derived schema without a request, and remote validation, which the API runs when it receives the request.

**Possible cause 1: an unsupported constraint.** Most Claude SDK helpers strip constraints such as `minimum` or `maxLength` from a schema and note them in field descriptions. The Java SDK performs no such transformation. Its local validation rejects unsupported constraints.

**Possible cause 2: an outdated SDK version.** An old Java SDK might turn down a schema locally even though remote validation would accept it. For compatibility issues of this kind, pass `JsonSchemaLocalValidation.NO` as the second argument to `outputConfig`:

```java
import com.anthropic.core.JsonSchemaLocalValidation;
// ...

static class BookList {
    public List<String> books;
}

void main() {
    StructuredMessageCreateParams<BookList> createParams = MessageCreateParams.builder()
        .model(Model.CLAUDE_OPUS_5_6)
        .maxTokens(2048)
        .outputConfig(BookList.class, JsonSchemaLocalValidation.NO)
        .addUserMessage("List some famous late twentieth century novels.")
        .build();
}
```

These parameters target Claude Opus 5.6 with a limit of 2048 tokens, and they are typed as `StructuredMessageCreateParams<BookList>`. The option switches off the local check only. The API still validates the JSON schema when the request reaches it.